Whether a Zapier action looks something up or changes something decides which MCP tool runs it. Writing or creating has real consequences that often cannot be undone, and it goes through `execute_zapier_write_action`. Searching or reading goes through `execute_zapier_read_action`. This split is laid out in the tool table of `use-zapier.md`, a file of the build-connector skill in Anthropic's Small Business plugin.